Workflows that members built around Claude filing tickets or reading a wiki stop working when an administrator revokes write access or removes the link to that application. Giving members more reach has no such cost to them. For this reason, Claude Enterprise administrators should treat reductions carefully, and they should tell members about every change, whichever way it goes. The risky direction is known as narrowing connector access, and the harmless one as widening it.